A stay's price can change in two ways in the travel demo of Anthropic's anthropics/commerce-agents repository. Moving the nightly rate for a window of dates uses `stage_promotion`, which takes effect as a rate override. Moving the base rate, meaning the price in the catalog, uses `stage_price_update`. Both belong to the example's `MerchantBackend`, which has analysis off and handles the occupancy fixture's stays over the storefront's own `MockTravel`. That class is `MockTravelMerchant`, in `api/mock_merchant.py`.